A support assistant where one thread lasts for a long period, and a prompt that sends Claude through round after round of tool use until the context window is at risk, represent the two workloads best served by automatic summarization at a token count. The first is long-lived multi-turn chat, and the second is a task with heavy follow-up work. Claude Platform addresses both with threshold compaction, currently in beta.